**We're a small team and don't spin up a new channel for every outage. We just talk it through in our on-call channel. Will Anthropic's On-Call Kit cope with that?**

Yes, and that arrangement is the default. The `STACK.md` template in the On-Call Kit (anthropics/oncall-kit), which maps each capability to what your team really uses, includes an `incidents` capability for recording where incident records live. Threads in the on-call channel are marked as the default location. The alternatives listed are per-incident channels, pager incidents and tickets. The Notes cell in that row records how a human opens an incident, and the template's placeholder gives a "🔴 INC:" thread as its example.